The plan brief of `/math-proof:siege`, the multi-agent skill in the math-proof plugin for Claude Code, is the instruction text for the judge that plans each round of work on a hard mathematics problem. Several of its placeholders are filled according to the round number r. `{CONCLUDE_RULE}` has one wording when r < MIN_ROUNDS and another when r ≥ MIN_ROUNDS. `{HORIZON}` stays empty while r ≤ MAX_ROUNDS−2 and carries text only in the last two rounds. `{ESC_SUMMARY}` is empty when r < ESC_ROUND and is filled from ESC_ROUND onward.